**What a new account must pass in Anthropic's authentication example**

Eight characters is the minimum password length in the authentication example of Anthropic's "Scaling agentic coding across your organization", and the password also needs one uppercase letter, one lowercase letter, one digit and one of `@$!%*?&`:

```python
self.min_password_length = 8
self.password_pattern = r'^(?=.*[a-z])(?=.*[A-Z])(?=.*\d)(?=.*[@$!%*?&])[A-Za-z\d@$!%*?&]'
```

That strength check runs together with a regex test of the email format and a comparison of the password with its confirmation. After those, an existing address is turned away with "Email already registered". No password is hashed and no user is created until all of these pass in the `register` method of the sample `AuthSystem` class.